A publishing specialist at a brokerage is asked to check the layout of a draft in which all the graphics are bunched together and several pages are half empty. She wants a standard to measure it against. The initiating-coverage skill in Anthropic's financial-services repository gives one in Task 5 (Report Assembly). The report should be text-dense, with charts every 200-300 words, so the images are spread through the document alongside the writing. Page coverage should be 60-80%, with text and visuals on every page. "Dense" is one of the qualities that the skill says the report must have. By that standard, she would flag long runs of prose without a chart, as well as pages where most of the space is blank.